**Last I heard, .mcpb desktop extensions never start from the org-plugins folder. Is that still true? We already have our server packaged as one.**

That holds only for versions before Claude Desktop 20.10192.0. From 20.10192.0 on, a plugin in Claude Desktop on 3P's system-wide `org-plugins/` directory can bundle a local MCP server as a desktop extension, a `.mcpb` or `.dxt` file. Put the file in the plugin's folder and give its path from that folder in `plugin.json`:

```json
"mcpServers": "./internal-search.mcpb"
```

Two kinds of file still won't start: one that requires a setting from the user, such as an API key, and one that `plugin.json` names by its web address.